Each file frame describes the uploader as well as the file. A file frame is the request sent to an organization's AI security server by an Inference hooks file check (beta, Claude Enterprise) on a claude.ai upload. It holds the member's ID, email address and group names, each when available. It also names the app that the member used, and it includes the conversation ID if that app sends one.